**Run schedule for a trimmed eval**

A trimmed eval of a Claude-powered app keeps the K most discriminating (highest-signal) cases for iteration and schedules runs like this:

| When | Cases run |
|---|---|
| Baseline, once | Full set |
| Every improvement round | K cases |
| Final winner, once | Full set |

The last run confirms the result. K-case scores and full-set scores come from different populations, so they never belong in the same comparison.